**Q: IT says the Ping email mismatch is fixed. What do I run in Claude Code to get logged in again?**

Re-run the SSO login from the Claude Code CLI:

```
claude auth login --sso
```

If your organization is a Console organization, add the console flag:

```
claude auth login --console --sso
```

Then confirm that the email you're authenticated with matches your provisioned seat. This is the verification step for Claude Code users on Enterprise plans or Console organizations with SCIM provisioning, where PingOne or PingFederate had been sending one email for provisioning and another for SSO. Retry after your admin has corrected the mapping, completed a full re-sync and seen the updated emails in the provisioning logs.